After installing a Claude Code plugin, a designer named Yusuf filled in its setup questions and now wonders where his answers went. His administrator, Beth, has a related question: developers see install suggestions from several plugin marketplaces, and she wants to pick which ones may suggest.

Yusuf's answers are held in `pluginConfigs`. That Claude Code setting stores the answers given to a plugin's configuration dialog. It can go only in user settings (`~/.claude/settings.json`) or managed settings, so a project's `.claude/settings.json` is the wrong place to look.

Beth needs `pluginSuggestionMarketplaces`. It chooses which marketplaces can surface plugin install suggestions in `/plugin`. Its scope is narrower still: it works only in managed settings, the settings an organization deploys. Beth adds it to her deployment, because user, project, and local files do not accept it.